A developer deciding whether to add a state parameter or PKCE (Proof Key for Code Exchange) to a Zoom integration faces that choice in just one flow. Neither applies to Server-to-Server (S2S) OAuth, Device Flow or the Chatbot flow. The OAuth flows guide in the Zoom plugin for Claude, part of Anthropic's knowledge-work-plugins repository, ties both to User OAuth, where it rates the state parameter as recommended and PKCE support as optional.